The marketing director of a hotel chain has a thick guideline document that nobody opens, and her brand reads differently on every channel her teams publish to. She wants rules that work while content is being made.

Brand.ai addresses this kind of problem. It is a small professional services company based in North America, and it built its AI-powered brand management platform on the Claude Platform, Anthropic's product for building with Claude. According to Anthropic's customer case study on brand.ai, the platform turns static guidelines into dynamic "brand engines" that keep a brand consistent across touchpoints, meaning the many places where people meet the brand. The case study's reasoning is that static guidelines written by agencies no longer work when global teams create content constantly. It describes brand.ai as converting years of agency work into an instant system that keeps the human touch.